A language-tutoring app runs each lesson as a new Claude Managed Agents session. On Monday the agent works out that a learner keeps confusing two verb tenses, and on Thursday it starts from nothing and makes the same discovery again. The developer suspects a bug, but this is the default behavior: a session can't see what the agent learned in earlier sessions.

The feature that fits is a memory store, which is in public beta. A memory store is a collection of small text documents that is scoped to a workspace and persists across sessions. The developer creates a store and attaches it to each lesson's session through `resources[]`. The agent can write a note about the verb tenses on Monday, and because the note outlives that session, it can read the note in Thursday's lesson.